**Q: I evaluate models for an engineering team, so I'm curious about specifics. When Tabnine tested Claude, which capabilities stood out?**

Three are recorded in Anthropic's case study on Tabnine, the AI coding assistant. Brandon Jung, Tabnine's VP of Ecosystem, said that during evaluation the team was impressed by Claude 3.5 Sonnet's quality of code explanations and by its accuracy in code completion. The third strength was test generation: in that same evaluation Claude excelled at producing tests, covering tricky edge cases buried deep in the code. These findings came while Tabnine was searching for a more sophisticated large language model than the proprietary in-house one it had used at first.